An owner may want the 30-day content brief to use a tool that is not connected, or that lies outside the connectors named in the content-strategy skill of Anthropic's Small Business plugin. The named ones are the tested paths rather than a limit, so there is a route in: look in the connector directory first, use Zapier otherwise, and never hand-build against a raw API. A tool added this way joins as an optional connector, subject to the same approval gates as the others. Claude is instructed to offer this route through `build-connector`.